A prompt instruction can ask Claude to finish every batch action with a screenshot when it uses the computer use tool (`computer_toolset_20260801`) on the Claude API. A batch action is a response containing several desktop actions, run in order by the application. The instruction goes in the system prompt and tells Claude to end each group of actions with a `screenshot` call. It is an alternative to the application adding its own screenshot, as an extra `image` block, to the batch's last result.